**Decision guide: who claims the work and launches the sandbox?**

A team that self-hosts sandboxes for Claude Managed Agents can give each session a fresh sandbox, with a separate filesystem, resource limits and network controls. This is the sandbox-per-session pattern. Managed Agents is a beta feature (header `managed-agents-2026-04-01`) on both the Claude API and Claude Platform on AWS. The pattern has three setups, which differ in the component that claims work and the component that starts the sandbox.

| Setup | Claims work | Launches the sandbox |
|---|---|---|
| Helm chart on Kubernetes | Anthropic's dispatcher | The dispatcher starts a pod per session on your cluster |
| Spawn script | The `ant` CLI | Your script, on any platform |
| SDK poller | Your own code | Your own code |

**Choose the Helm chart** if you operate a Kubernetes cluster on Google Kubernetes Engine, Amazon EKS or elsewhere. Anthropic publishes the chart, `cma-sandboxes`, and its images, and its dispatcher polls the environment's work queue for you. Check one limit first: the chart's pods run the `ant` CLI worker and don't support custom tools. They do support memory stores, with the default sync settings.

**Choose the spawn script** if your sandboxes run on another platform and you want the `ant` CLI to handle claiming while your script handles the launch.

**Choose the SDK poller** if both steps should live in your own code.

Data retention is a property of the product to know alongside this choice. Managed Agents is not eligible for zero data retention (ZDR), and the one exception is self-hosted Managed Agents under Legacy ZDR. A session is a stateful resource, and its transcript persists until you delete it.